`Nothing pushed` or `Nothing committed or pushed`, with a sentence about your unpushed commits, can come from Claude Code's `/ship` command in a terminal when your pull request is already open. `/ship` didn't push those commits, for example because a file in them has a name such as `password.txt`. No watch (Claude's ongoing work on the pull request) starts, and a running watch on that pull request in this session ends. If the commits should go up, run the message's `git push` line. If not, take the file out of every unpushed commit. Then run `/ship` again.